Facing a blank page, a newly hired trial manager needs a layout showing what happens to participants at every appointment. The NIH/FDA clinical trial protocol template, part of the clinical-trial-protocol skill in Anthropic's `anthropics/healthcare` repository, provides an example Schedule of Activities, to be modified as appropriate. It is a grid with procedures as rows, visits as columns and an X wherever a procedure is done. An excerpt:

| Procedures | Screening (Day -7 to -1) | Visit 1 Day 1 |
|---|:---:|:---:|
| Informed consent | X | |
| Randomization | | X |

Further rows include demographics, medical history, study intervention administration, concomitant medication review, physical exam, vital signs, performance status, hematology, serum chemistry, pregnancy test, EKG, adverse event review, imaging, other assessments (e.g., immunology assays, pharmacokinetic) and completing Case Report Forms (CRFs). The manager changes rows and visits to fit his own study.